**Is Priority Tier an account-wide switch, or does something get decided each time I call Claude?**

The decision happens on each request. While handling a Claude API call, Anthropic checks whether your organization has sufficient Priority Tier capacity in input tokens per minute and in output tokens per minute. With enough capacity, the request is assigned to Priority Tier. Without it, the request proceeds at standard tier instead. During a traffic spike, then, two otherwise identical calls can land on different tiers, and `usage.service_tier` in each Messages API response shows which one applied. All of this concerns organizations with an existing Priority Tier commitment, since service tiers are legacy and commitments are no longer available to buy.